`client.beta.environments.create` is the Python SDK call that creates a Claude Managed Agents (beta) environment. The example builds a cloud environment with `limited` networking and a single allowed host, a help center that a support agent reads with `web_fetch`. The agent's order lookup is run by your application, so no host is listed for it.

```python
environment = client.beta.environments.create(
    name="support-agent",
    config={
        "type": "cloud",
        "networking": {
            "type": "limited",
            "allowed_hosts": ["help.example.com"],
        },
    },
)
```